A subtitling tool lets editors stop a job after uploading the wrong video. The stop button should shelve the job, but the call is refused whenever the agent is still busy, and swapping it for a removal call changes nothing.

Claude Managed Agents (beta) treats both operations alike: a session whose status is `running`, meaning the agent is actively executing, can be neither archived nor deleted. The button needs three steps:

1. Send a `user.interrupt` event by itself.
2. Wait until the session's status is `idle`.
3. Archive the session to keep its history, or delete it permanently.

The Python SDK can check the status before the last step:

```python
retrieved = client.beta.sessions.retrieve(session.id)
if retrieved.status == "idle":
    client.beta.sessions.archive(session.id)
```

An `idle` session with an open workflow run might still return a 400 error, so those runs should end first.